Marcus, a self-employed electrician, is closing up for a family holiday. He wants to check what his out-of-office setup currently says, change it, and switch off a side-business mailbox that he won't be reading. He uses Airmail on his Mac and would like to handle this from Claude.

The Airmail plugin in the Claude marketplace links Claude to the Airmail email client for macOS through Airmail's MCP server. Among the tools on its listing, five deal with accounts and settings:

```
get_account_settings
update_account_settings
get_vacation_settings
set_vacation_settings
enable_disable_account
```

Four of them form read-and-change pairs by name. For his holiday, Marcus's check corresponds to `get_vacation_settings` and his change to `set_vacation_settings`. General account settings have `get_account_settings` and `update_account_settings`. The fifth tool, `enable_disable_account`, puts turning an account on and turning it off under a single name, which fits the side-business mailbox.